**Q: I assumed that Claude, when reached through Apple's Foundation Models framework, could only write text from what it already knows. No live lookups, no running code. Is that so?**

No. According to Anthropic's June 8, 2026 announcement of its Swift package for Apple's Foundation Models framework, Claude can also search the web for current information and execute code for data analysis when called this way. Those two abilities come in addition to the multi-step reasoning and code generation that Anthropic gives as reasons to hand a request from Apple's on-device models to Claude. The package handles tool calls as well as streaming and structured responses, bringing results back into the app's SwiftUI view.